Choosing how to build on Claude Platform starts with the shape of the workload. If a job runs for a long time or proceeds asynchronously, the better match is a ready-made, configurable harness hosted in managed infrastructure, which Anthropic offers as Claude Managed Agents. If the team intends to write its own agent loop and wants fine-grained control, it should prompt the model directly through the Messages API. These are Anthropic's two options for building with Claude.